`spinnerTipsOverride`, the setting for custom tips in Claude Code's spinner line, is accepted in any settings file, though not every file can use every part of it. Tip objects, `tipsFile`, `label` and `excludeDefault` are honored from user settings, the `--settings` flag and managed settings. From project and local settings, Claude Code reads plain string tips only. Claude Code v2.1.247 or later is required for tip objects, `tipsFile`, `label`, and the rule limiting project and local settings to plain strings. This form works in a project file:

```json
{
  "spinnerTipsOverride": { "tips": ["Run /review before opening a PR"] }
}
```